The MCP Scientific Computing Interest Group covers long-running computation: simulations, solver runs, and batch or HPC (high-performance computing) job submission. It examines how these workloads map onto the tasks architecture of the Model Context Protocol (MCP) for asynchronous execution, progress and cancellation. The Tasks and Events WG (working group) is a related group, because Tasks are the foundation for long-running simulation and job-submission workflows in high-performance computing.